A greenhouse operator records time-lapse footage of seedling trays and wants a written summary of when each tray sprouted and when leaves began to droop. The developer has video files and no clear way to get Claude to look at them.

With Claude Opus 4.5 or Claude Opus 4.6, you can analyze a video by breaking it up into frames. The developer extracts still images from the footage, gives them to Claude, and asks for the changes seen from one to the next. The method draws on a strength of these two models: their vision is improved over previous Claude models, and they perform better on image processing and data extraction, particularly when multiple images are in context. A sequence of frames from the greenhouse camera is that kind of multi-image input.